A trial coordinator has two notes for the same patient that give different values for one lab result. He hopes the extraction tool will pick the right one and then tell him whether the patient qualifies.

The clinical-note-extract skill, part of the healthcare plugin in Anthropic's anthropics/healthcare repository, does neither. Its `failure-modes.md` lists both tasks among the things the skill does not solve. Reasoning over the extracted values, which covers causality, temporality across notes and eligibility logic, is a downstream skill's job. Cross-note reconciliation is also out of scope: two notes that disagree about a value are reconciled by the caller.

The skill returns one record per note, and each worker sees only one note. The coordinator therefore gets both values with their verbatim spans, and his own process must resolve the disagreement and apply the eligibility logic.